Fatima leads a small agency whose Claude Code plugins are scattered: one in the shared repository, one on GitHub, one published as a package. Her current method is a wiki page of download links.

A plugin marketplace fits better. In its `marketplace.json`, each plugin entry has a required `source` that tells Claude Code where to fetch that single plugin. The value is either a relative path string or an object whose own inner `source` key names the type:

```json
"plugins": [
  { "name": "notes", "source": "./plugins/notes" },
  { "name": "formatter", "source": { "source": "github", "repo": "your-org/formatter" } }
]
```

Seven plugin source types exist: relative path, `github`, `url`, `git-subdir`, `npm`, `archive`, and `command`. Because every entry carries its own `source`, Fatima can give each plugin the type that matches where it lives.